The Expensify MCP server, which connects Claude directly to a user's Expensify account, comes with three tools according to its listing in the Claude marketplace. In the order given there, they are `GetCurrentUser`, `GetWorkspaceList`, and `Search`. The listing gives these tools by name only, under the heading "Tools", and describes the server's overall purpose as searching and analyzing Expensify data.